Marta leads a small team that ships agents over the Model Context Protocol (MCP). She has little spare time, but she would like a regular, short slot for hearing technical discussion on agent interoperability, and she wants to know who runs it.

The MCP Agents Interest Group holds a Working Session every week, and it lasts 30 minutes. Its purpose is technical discussion, research, and proposal review, so it suits both following the work and seeing proposals examined. The group's Facilitator is Luca Chang of Amazon Web Services, whose GitHub handle is @LucaButBoring. To find the session, Marta goes to meet.modelcontextprotocol.io, where the group's meetings are published. A weekly half hour fits her calendar, and the group's mission matches her work: making interactions with agent-backed systems interoperable over MCP.